`inference.model_fallback` has to come out of a self-hosted Claude Managed Agents configuration before the server moves to the `gateway` provider. It is among the settings that `gateway` doesn't accept, and a server that still carries any of them after the switch won't start. Remove it, along with any other unaccepted setting, and only then change the provider. This comes up when turning off streaming, which requires `gateway`.